**Listen first, then speak: a subtitle-fixing job**

A film-festival developer has created a Claude Managed Agents session and wants to give it a subtitle clean-up task, but isn't sure whether to send the task or start listening first. The Python pattern that replaces a Messages API loop opens the event stream first and sends the task from inside that block:

```python
task = "Fix the timing errors in the subtitle file."

with client.beta.sessions.events.stream(session.id) as stream:
    client.beta.sessions.events.send(
        session.id,
        events=[{"type": "user.message", "content": [{"type": "text", "text": task}]}],
    )
    for event in stream:
        if event.type == "session.status_idle":
            break
```

The task travels as a `user.message` event containing a text block. Iteration continues until `session.status_idle`, the event a session emits when the agent has nothing more to do. History stays on the server, so there is no message array to extend. Claude Managed Agents is in beta, with header `managed-agents-2026-04-01`.